**Two ways EFS data can miss your bucket**

Data can fail to reach a customer-owned Google Cloud Storage bucket, with nothing flagged in the Claude Console, once you exceed Anthropic's limit on buckets or on workspaces in Enterprise Frontier Safeguards (EFS, in beta). Separately, an organization with Legacy Zero Data Retention on Claude Models on Google Cloud (Anthropic managed) may see Sealed Safety Data stored in Anthropic-managed storage initially. If you plan on several buckets or many workspaces, or you fit the second description, talk to your Anthropic account team ahead of selecting or attaching the bucket.